**From a rough range to an estimate for this file**

A developer holding a 40-page annual report wants a cost figure for that report, and the typical 1,500–3,000 text tokens per page leaves a wide spread: 60,000 to 120,000 before page images. Where the file lands depends on its content density. To estimate costs for a specific PDF on the Claude API, use token counting. Standard API pricing applies to the tokens, with no added PDF fee.